A dictionary project turns scanned word lists into structured entries, and one volume needs about 220,000 tokens of response. The developer currently splits each volume in two and stitches the halves together by hand.

The split exists because Claude Haiku 5.5's 128K max output is the limit of the synchronous Messages API. On the Message Batches API, a beta capability raises the ceiling to 300K output tokens, enough for the whole volume. It requires this beta header:

```
output-300k-2026-03-24
```

Both conditions apply: the request goes through the Message Batches API, and it carries the header. Besides Claude Haiku 5.5, the header enables 300k batch output on Claude Opus 5.5, Claude Opus 5, Claude Opus 4.8, Claude Opus 4.7, Claude Opus 4.6, Claude Sonnet 5.5, Claude Sonnet 5, and Claude Sonnet 4.6.